**Christmas is over, and half my Etsy listings still have Christmas tags. Does the Seasonal Planner for Etsy plugin deal with leftovers like that?**

Yes, that is the purpose of `after-season-cleanup`, a skill included in the Seasonal Planner for Etsy plugin from the Claude marketplace. It finds the Etsy listings that still have holiday tags after the holiday and swaps the tags back. The skill is meant for the point when a holiday has ended and a seller asks to remove Christmas, Valentine or other seasonal tags, which matches your situation. As for timing, another skill in the plugin, `seasonal-calendar`, gives dates for the clean-up week along with the date to start preparing and the holiday itself.